If a Claude Files API response includes a file's expiry time only for files that were given one, the request may be carrying the old beta header. Go developers who read `ExpiresAt` should go through `client.Files` without any beta header, on version 1.65.0 or newer of the Anthropic Go SDK. The header that produces the only-when-set behavior is `files-api-2025-04-14`.